A Priority Tier commitment belongs to one model, and the Claude API's beta advisor tool involves two: the executor, which performs the task, and the advisor, which supplies guidance mid-generation. Holding a commitment on the executor model does not carry over to advisor calls. Those calls run at Priority Tier only when your organization has a commitment on the advisor model as well.